A hobbyist edits the agent's instructions and starts another run, but nothing changes. How do her edits reach the running system?

Prompts in Anthropic's archived riv2025-long-horizon-coding-agent-demo are baked into the Docker image, so changes to code or prompts need a rebuild and a push to ECR, the image registry. `make show-config` gives the ECR URI:

```bash
make show-config
aws ecr get-login-password --region us-east-1 | docker login --username AWS --password-stdin <ECR_URI>
docker build --platform linux/arm64 -t <ECR_URI>:latest .
docker push <ECR_URI>:latest
make update-runtime-env
make get-runtime
```

The build targets ARM64 because AgentCore runs on Graviton. `make update-runtime-env` makes the runtime pick up the new image and env vars. She then checks `make get-runtime` until it shows `"status": "READY"`, which the project's CLAUDE.md puts at about 15-20 seconds.